**Q: What statuses does the grant-rfp-writer skill use to track bids and applications?**

The grant-rfp-writer skill in Anthropic's Small Business plugin keeps a pipeline record: every opportunity ever touched, in one place, each with a state. There are seven states:

- **Watching:** forecast or anticipated, not yet posted.
- **Reviewing:** posted, with the go/no-go (the decision whether to pursue) in progress.
- **Pursuing:** go decision made, drafting.
- **Submitted:** in, with the submission date and confirmation.
- **Won:** awarded, and post-award obligations now apply.
- **Lost:** not awarded, with the debrief if one was taken.
- **No-bid:** declined, with the reason.

Because the record covers everything touched, lost and declined opportunities stay in it along with the active ones.